Homeowners return to a renovation planner's chat for months, discussing tiles, contractors and paint in one growing thread. The Go developer behind it drops the oldest messages by hand and wants the Claude API to manage the history instead.

Compaction, a beta feature that returns a summary in a compaction block, fits this case. In the Anthropic Go SDK, the request names the beta `compact-2026-01-12` and lists one compaction edit, an empty struct, under `ContextManagement`:

```go
params := anthropic.BetaMessageNewParams{
    Model:     "claude-opus-5-6",
    MaxTokens: 16000,
    Betas:     []anthropic.AnthropicBeta{"compact-2026-01-12"},
    ContextManagement: anthropic.BetaContextManagementConfigParam{
        Edits: []anthropic.BetaContextManagementConfigEditUnionParam{
            {OfCompact20260112: &anthropic.BetaCompact20260112EditParam{}},
        },
    },
    Messages: []anthropic.BetaMessageParam{ /* ... */ },
}

resp, err := client.Beta.Messages.New(ctx, params)
if err != nil {
    log.Fatal(err)
}
```

Here `claude-opus-5-6` is Claude Opus 5.6. The planner appends each response to the history with `resp.ToParam()`, and it never displays or logs the summary, which can hold secrets.